**How can I measure how long Claude Code self-hosted runners take to become useful after a work order goes out?**

Claude Code 2.1.330 added two metrics to the self-hosted runner's `/metrics` for this. Both count seconds from the work order, but they stop the clock at different points and apply to different runners.

`claude_code_self_hosted_runner_order_to_registered_seconds` covers the time from the work order being issued to the registration being accepted. It is reported on runners spawned by an orchestrator.

`claude_code_self_hosted_runner_order_to_first_session_seconds` covers the time from the work order to the first session being handed over. It is reported on runners started for a session.

Pick the first for registration delay and the second for time until a session arrives.